**Why an empty managed URL list doesn't lock down Claude Code hooks**

An administrator might leave the managed list of HTTP hook URLs empty and expect that to close off HTTP hooks as a route for session content to leave the machine. Claude Code merges that list, `allowedHttpHookUrls`, across settings files, which lets a developer add entries to it. The managed setting that determines which hooks run is `allowManagedHooksOnly`. For an audit trail of hooks, export the OpenTelemetry events `hook_registered`, `hook_execution_start` and `hook_execution_complete` to your backend.